**Worked Example: One Research Session with Coinversa Pulse**

This example follows an analyst who has connected Coinversa Pulse, the Claude marketplace plugin for live Hyperliquid trading data. Most of her prompts come from the plugin's listing.

**Starting with crypto.** She opens with "Are the best traders long or short Bitcoin right now?" The question suits the plugin because, by its listing's account, Coinversa Pulse tracks every Hyperliquid wallet and sorts traders by track record, from smart money and whales to "exit liquidity". The aim is to show who holds which position in addition to the price. Her follow-up is "Where are the big liquidation clusters on ETH?"

**Moving beyond crypto.** Next she asks, "What are top traders and whales doing on the S&P 500?" and then "Is gold crowded? Is open interest building into this move?" Both are in scope. The listing names stocks (S&P 500, Tesla, Nvidia, Apple), gold and oil alongside Bitcoin, Ethereum, Solana and hundreds of crypto markets. She keeps one condition in mind: each of these is covered as traded on Hyperliquid.

**Narrowing to traders.** She asks, "Who are the most profitable traders this month?" To study one trader more closely, she asks Claude to profile a particular wallet. Coinversa Pulse supports this for any Hyperliquid wallet, and the profile includes PnL (profit and loss), win rate, biggest wins and losses, and drawdown.

**Reading the results.** She treats all of it as analytics, since the listing says that the plugin's output is not investment advice.